An outdated seating chart has to come out of a theater box-office agent's workspace. The developer has two identifiers in the logs, one beginning with `file_` and one with `sesrsc_`, and is unsure which one the removal needs.

In Claude Managed Agents (beta, header `managed-agents-2026-04-01`), removing a file from a session takes the session resource ID, the one that looks like `sesrsc_01ABC...`. It is returned when the resource is added and again when the session's resources are listed. The HTTP request is `DELETE /v1/sessions/{session_id}/resources/{resource_id}`. In the Python SDK, with `resource` being the object returned by `client.beta.sessions.resources.add()`:

```python
client.beta.sessions.resources.delete(resource.id, session_id=session.id)
```

The resource ID is the first argument, and the session ID goes in the `session_id` keyword. If the ID was never saved, `client.beta.sessions.resources.list(session.id)` supplies it.